On his first day at a research institute, a data scientist installs Claude Code and expects to create an API key before he can start working. A colleague tells him that their organization doesn't allow API keys, and he wonders how he is supposed to get in.

He can use his Console account. If an organization doesn't allow API keys, its developers can now sign in to Claude Code with their Console account by running one command:

```
/login
```

Because the sign-in relies on the Console account, no one has to create an API key first. Anthropic describes this option specifically for organizations that don't allow API keys, which is the institute's case, so he runs `/login` in Claude Code and signs in that way.